An investor asks a start-up's chief scientist how long their small designed binder will stay in the bloodstream, and whether software can read that from the sequence.

According to the thresholds reference of Anthropic's binder-gauntlet skill, proteins well below albumin's size (67 kDa) are filtered by the kidneys, with a practical cut-off of about 30–50 kDa. Unmodified small proteins therefore clear in minutes to hours. Ecallantide (7 kDa) has a half-life of 2.0 h, and anakinra (17 kDa) 4–6 h.

On the software question, the reference states that there is no validated model from sequence to pharmacokinetics (PK) for non-antibody proteins. Half-life is set by format, such as Fc fusion, albumin binding or PEG/PAS/XTEN. A size-parameterised two-pore PBPK (physiologically based PK) model by Li & Shah (2019) does predict plasma PK across protein sizes a priori.